**Troubleshooting: an MCP release date or proposal is not where you expected**

*Symptom: a roadmap lists a Model Context Protocol (MCP) specification release for December 2026.*
That target predates SEP-3398, "Release Cycle Updates," a Process-type SEP (an MCP proposal) created on 2026-09-17 and accepted on 2026-10-14. The transition it proposes shifts the December 2026 target to late March 2027. The recurring March and September cadence follows from there.

*Symptom: a computed "last Tuesday" date is being treated as final.*
Under SEP-3398, releases come six months apart and generally fall on the last Tuesday of March and September. That rule describes the usual case. The release managers, who coordinate each cycle, confirm the actual day in that cycle's published calendar, so use the calendar date.

*Symptom: a team expects the release to slip because a proposal it depends on is incomplete.*
The process works the other way around. An unfinished proposal is carried to a later cycle, and the release date does not move to accommodate it. Plan around the later cycle for that proposal.

*Symptom: a colleague asks where these rules come from and whether they were adopted.*
SEP-3398 has the status Accepted and corresponds to PR #3398. Kurtis Van Gent (@kurtisvg) is its author, and he is also its sponsor on behalf of the Core Maintainers. It was written to establish a predictable release cycle for the MCP specification.